A `model_group` entry in Claude's Rate Limits API (part of the Admin API) stands for one set of limits shared by several model versions. Its `models` field names every model ID and alias that counts against that set, which makes it the place to look up the group for any model string. On other group types, such as `batch`, the field is `null`. This Python lookup guards against that case:

```python
import anthropic

client = anthropic.Anthropic()

for entry in client.organization.rate_limits.list():
    if entry.models and "claude-opus-4-7" in entry.models:
        print(entry.group.type, entry.models)
```